To connect AppKit/SwiftUI views with both the Zoom Video SDK for macOS and a Token API, a macOS app can place one component between them: the views talk to it, and it calls the SDK and the Token API. This middle component is named the Session Coordinator. The layout comes from the macOS Architecture Concept page in the Video SDK skill of the partner-built Zoom plugin, which Anthropic's knowledge-work-plugins repository on GitHub holds at `partner-built/zoom-plugin/skills/video-sdk/macos/concepts/architecture.md`.